The AWS managed policies `AnthropicFullAccess`, `AnthropicLimitedAccess` and `AnthropicReadOnlyAccess` each include the two AWS STS permissions that Claude Platform on AWS demands of its callers: `sts:GetWebIdentityToken` and `sts:TagGetWebIdentityToken`. Administrator access covers both actions too. A principal governed by a custom IAM policy has no such head start, and that policy has to grant the pair itself.